An engineering manager, Tomás, is choosing an AI coding assistant for a mixed team. Two developers live in the shell, several use VS Code, one uses a JetBrains IDE, and a designer who codes prefers a browser. Some of them have personal Claude plans, while the company also has an Anthropic Console account.

Claude Code covers all of these habits. Its surfaces, meaning the places where it runs, are the terminal CLI, IDE extensions for VS Code and JetBrains, a desktop app, and the web. A Claude subscription works on every one of them. Three surfaces accept more: the Terminal CLI, VS Code, and JetBrains also support an Anthropic Console account and third-party providers. Tomás can therefore point Console users to the terminal, VS Code, or JetBrains, and the designer can use the web version with a Claude subscription.